The trigger for `vault_credential.refresh_failed`, one of the vault webhooks in Claude Managed Agents (beta), is a failed refresh of an `mcp_oauth` credential. Two causes lead to it: the refresh token is invalid, or the OAuth server returns an irrecoverable error. Like other webhook events, it carries just the event `type` and `id`, so the handler uses a `GET` call to fetch the object.